**If the Claude revoke request succeeds, can I just mark the user as disconnected?**

Read the body first. In the beta for signing in with Claude, a successful call to `https://auth.claude.com/v1/oauth/revoke` returns `revoked_connection_ids`, which names the sign-in connection (the lasting link between your app and the user's Claude account) that ended:

```json
{
  "revoked_connection_ids": ["ocon_01HV9Z"]
}
```

An ID in that list confirms the unlink. An empty list tells you the request unlinked nothing, and it has two possible causes: the connection might have ended already, or the token you sent might not meet the sign-in revocation rules. When the link might still be active, finish the job another way. Unlink it in the Claude Console, or have the user unlink your app on claude.ai.